**Who creates the Claude apps gateway's Postgres tables?**

An operator does not build the tables for the Claude apps gateway by hand. The data tables and a table called `_migrations` come from schema migrations that the gateway runs itself, both when it boots and each time it is upgraded. For that to work, the PostgreSQL role it connects with must be allowed to create tables and to alter them. A schema or database used only by the gateway limits how far that permission reaches.